**Q: Does reloading plugins in Claude Code drop every plugin MCP connection? And what happens if my Agent SDK code swaps the server list?**

A reload doesn't drop them all. When you reload plugins, Claude Code keeps the live connections of plugin MCP (Model Context Protocol) servers whose configuration is unchanged. A plugin server you haven't edited stays connected through the reload.

The Agent SDK case works the same way. If you replace the session's MCP server list from the Agent SDK without naming those plugin servers, Claude Code keeps their live connections too. Leaving an unchanged plugin-bundled server out of the new list therefore doesn't disconnect it.